A session event stream in Claude Managed Agents (beta) begins at the moment it opens. From then on it delivers real-time updates as the agent works, and it delivers nothing that was emitted earlier. This sets the order of operations for a client: open the stream first, and send events such as `user.message` second. Following that order avoids a race condition.